**I already clicked Let Claude try on a CAPTCHA earlier today. That's a standing permission, right?**

No, it is narrow and short-lived. **Let Claude try** is the Claude Desktop option that permits Claude to attempt a CAPTCHA or other human check in the built-in browser. One approval covers one check on one site, for up to three minutes. It doesn't extend to a second check or to another site.

You also won't always see the option, because it isn't available on every site or in every task. On Team and Enterprise plans, an owner has to allow **Let Claude try** before you can use it. The other choices are **Go to the page**, where you complete the check yourself, and **Dismiss**.